A letter-size file called `hello.pdf`, holding two strings of text and one line, can be made by drawing at explicit coordinates and then saving. The y positions are written relative to the page height, for example `height - 100` for "Hello World!". In the `pdf` skill of the research-agent demo in anthropics/claude-agent-sdk-demos, this basic creation example relies on reportlab's `canvas.Canvas`.

```python
from reportlab.lib.pagesizes import letter
from reportlab.pdfgen import canvas

c = canvas.Canvas("hello.pdf", pagesize=letter)
width, height = letter

# Add text
c.drawString(100, height - 100, "Hello World!")
c.drawString(100, height - 120, "This is a PDF created with reportlab")

# Add a line
c.line(100, height - 140, 400, height - 140)

# Save
c.save()
```